**Q: My understanding is that an abandoned trademark doesn't block a new one. Does Anthropic's clearance skill agree, and if so, why would it bother listing dead marks?**

Your understanding matches the skill's position. The `/ip-legal:clearance` skill in Anthropic's claude-for-legal repository says that a dead mark is not a bar. It still has Claude record one of four statuses for each similar mark (registered, pending, abandoned or cancelled), because the skill considers a dead mark potentially relevant in two ways: to fame, and to a predecessor's rights.

The skill also declines to settle the matter on status alone. When similar marks are found and the senior mark is weak, old, in a different class or abandoned, its recommended next step is to flag the mark for attorney review, since the triage will not make that call.